**Three steps to capture one participant's raw video**

Capturing raw frames from one meeting participant takes three steps in the `StartVideoCapture(uint32_t userId)` example of the zoom-meeting-sdk-windows skill, part of the partner-built Zoom plugin. With the Zoom Meeting SDK for Windows, the application starts raw recording, then builds a renderer from a delegate object, then chooses 720p and subscribes to that user's video. The function returns `false` whenever a step's check does not yield `SDKERR_SUCCESS`. The renderer doing the subscribing is an `IZoomSDKRenderer*` produced by `createRenderer`.

```cpp
// STEP 1: Start raw recording
if (recordCtrl->CanStartRawRecording() != SDKERR_SUCCESS) return false;
recordCtrl->StartRawRecording();

// STEP 2: Create renderer
SDKError err = createRenderer(&videoHelper, videoSource);
if (err != SDKERR_SUCCESS || !videoHelper) return false;

// STEP 3: Set resolution and subscribe
videoHelper->setRawDataResolution(ZoomSDKResolution_720P);
err = videoHelper->subscribe(userId, RAW_DATA_TYPE_VIDEO);
if (err != SDKERR_SUCCESS) return false;
```